The `first-run` skill of the computer-use-best-practices demo, in Anthropic's claude-quickstarts repository, gives Claude a firm rule about the `.env` file, which holds the user's API key: "Never read the contents of `.env`." Claude is told not to `cat` the file, not to `grep` it without `-q`, not to open it with `Read`, and not to display it in any other way. It may only check that the key is present, so the key never appears in the conversation or in Claude's context.